**Which PostgreSQL connections of a self-hosted Claude Managed Agents server have to bypass a pooler running in transaction mode?**

Two of them, assuming `store.backend: postgres`:

| Connection | Setting | Variable |
| --- | --- | --- |
| The one that listens for notifications | `store.listen_database_url` | `CMA_STORE__LISTEN_DATABASE_URL` |
| The one used by the `migrate` command | `store.migrate_database_url` | `CMA_STORE__MIGRATE_DATABASE_URL` |

A transaction-mode connection pooler can't carry either connection. The trap is the default: each setting copies the value of `store.database_url`, the main connection string, until you give it a value. If the main string leads to such a pooler, both connections follow it there, so set each to a connection string that avoids the pooler.